**What a hold notice has to tell its recipient**

A person who receives a preservation notice needs to see which matter it concerns, by name and reference number, and what their preservation obligations clearly are. The notice sets scope by date range, data types, systems and communication types. It prohibits spoliation, the destruction or alteration of relevant material, names a contact for questions, and requires acknowledgment. Anthropic's Legal Productivity Plugin lists these six points as the key template elements for discovery holds, or litigation holds, in the `/legal-response` skill.